A genealogy site transcribes old letters with `claude-sonnet-4-6` and has tuned its prompts around that model. Names and places are still pulled from the replies with string splitting. The developer would prefer clean records, but not at the cost of changing models.

No change is needed. Claude structured outputs make the response follow a JSON schema passed as plain JSON in `output_config.format`, and `claude-sonnet-4-6` supports them. The Claude 4-generation models supported for raw-schema structured outputs are:

- Opus: `claude-opus-4-8`, `claude-opus-4-7`, `claude-opus-4-6` and `claude-opus-4-5-20251101`
- Sonnet: `claude-sonnet-4-6`
- Haiku: `claude-haiku-4-5-20251001`

Two of these IDs carry a date suffix, the Opus 4.5 and Haiku 4.5 ones. The developer keeps the `model` value and adds `output_config` with `format` set to `type: "json_schema"` plus the schema.